`webinar:write:webinar`, `webinar:read:webinar`, `webinar:update:webinar` and `webinar:delete:webinar` are the granular OAuth scopes for the core Zoom webinar endpoints, according to the scopes reference in the Zoom plugin of Anthropic's knowledge-work-plugins repository. In that order, they correspond to Create a webinar, Get a webinar, Update a webinar and Delete a webinar. Every one of the four also has an `:admin` form and a `:master` form, such as `webinar:write:webinar:admin` and `webinar:write:webinar:master`.